**Do the beta Models methods differ from the regular ones, or is moving over just a change of path? We're heading to Claude API version `2026-10-21`.**

They are the same methods under the beta namespace, and that namespace is where you now send beta headers. The non-beta Models methods stop accepting `betas` (`Betas` in C# and Go, `.addBeta()` in Java), and the `ant models` commands stop accepting `--beta`. The paths are:

- Python, TypeScript, Ruby: `client.beta.models`
- C#, Go: `client.Beta.Models`
- Java: `client.beta().models()`
- PHP: `$client->beta->models`
- CLI: `ant beta:models`

The path is not the only difference. In the SDKs, the beta methods return `BetaModelInfo` where the non-beta ones return `ModelInfo` (in Ruby, `Anthropic::Beta::BetaModelInfo` and `Anthropic::ModelInfo`). C#, Go and Java also use params types that belong to the beta side.